At a logistics startup, the lone designer notices that the engineers beside her now ship features faster than she can draw them. She wonders whether anyone else has faced that gap.

Nate Parrott, the Anthropic product designer who built Claude Design, describes the same position. In the fall of 2025 he was the only product designer on Claude Code for VS Code. He worked with two engineers to reimagine everything Claude Code does for a friendly interface outside the terminal, and they shipped the beta at the end of September. Opus 4.5 arrived in November, and the Claude Code team began shipping fast and aggressively. By his account, the engineers were delivering far more than before while his own pace had not changed. "I needed to find a way to catch up," he wrote on July 24, 2026. That search led to the prototype that became Claude Design.